# Annotated State File: A Cost Climb That May Touch Harness Code

`/claude-api hillclimb` keeps its saved settings in `_state.json`. The excerpt below belongs to a Claude-powered app whose team wants a lower cost per request with accuracy held. The three file paths are this team's own.

```json
{
  "goal": {"target": "cost_usd", "direction": "lower", "hold": ["accuracy"]},
  "harness_paths": ["evals/run.py", "evals/grade.py", "evals/scoring_utils.py"]
}
```

**`goal`.** Reducing cost is the objective here, so round planning follows the `/claude-api` skill's cost-hillclimb guide, which adds a lever search order, pre-registered adoption gates and cost-specific stopping rules to the general loop. The skill's cost-optimization checklist targets the same goal for teams without an eval and does not govern work inside the loop.

**`harness_paths`.** Entries are repo-relative. `scoring_utils.py` appears because the eval command executes it; omitted, it would not be digested, and an unreviewed change to it could alter the eval silently. For listed files, any change since the user last ran the runner with `--approve-harness` makes the runner refuse to start, so the edit surfaces as a stopped round. The gate is a change detector, while the session allowlist for the runner command is the boundary itself.

**The scope agreed alongside the file.** The candidates for editing are the system prompt, a specific skill or instruction file the agent reads, tool descriptions, model choice or API parameters (`effort`, `thinking`, `max_tokens`), the agent loop or harness code, or all of them. This team chose all. It also confirmed by name that model choice, `effort`, `max_tokens` and caching are in scope, because for a cost or latency goal those are usually the biggest levers and should be explicitly in or out.